Suppose a backend agent on `claude-sonnet-5-6` should implement features itself, delegate nothing, and still get mid-turn guidance from `claude-opus-5-6`. In Claude Managed Agents (beta), subagents and workflows start out switched on in a `multiagent_20261001` block, so each needs an explicit `"disabled"`, while `advisor` gets `"enabled"`. With the Python SDK, this block is the `multiagent` argument of `client.beta.agents.create`:

```python
client.beta.agents.create(
    name="Backend engineer",
    model="claude-sonnet-5-6",
    system="You implement backend features end to end.",
    multiagent={
        "type": "multiagent_20261001",
        "advisor": {"type": "enabled", "model": "claude-opus-5-6"},
        "subagents": {"type": "disabled"},
        "workflows": {"type": "disabled"},
    },
)
```